**We've used the commercial-legal plugin for a while and I keep forgetting where the non-playbook settings sit. Where are things like redline style, the renewal alert channel and DocuSign status?**

They are spread over four groups of the practice profile in Anthropic's commercial-legal plugin, all reachable through `/commercial-legal:customize`:

- **Review preferences** holds redline style, explanation depth, and whether a stakeholder summary is produced by default.
- **House style** holds document format, the signature block, the renewal-alert channel and the deviation-log format.
- **Workflow** holds matter workspace paths, the intake path and the renewal watcher cadence.
- **Integrations** holds the status of Ironclad, DocuSign, Slack and document storage, along with fallbacks.

So redline style is a review preference, the renewal-alert channel is house style, and DocuSign status is under integrations.